A site reliability engineer built a custom agent in Claude Code and wants checks before and after its tool calls, active only while that agent is running. A colleague who publishes a plugin asks whether she is still limited to shell-style triggers.

Claude Code 2.1.0 added hooks support to agent frontmatter, the agent file's settings block. An agent can define PreToolUse, PostToolUse and Stop hooks there, scoped to the agent's lifecycle. The release also added hooks support for skill and slash command frontmatter, and a new hook config:

```yaml
once: true
```

For the plugin author, the limit was lifted. Plugins previously supported only command hooks; 2.1.0 added support for prompt and agent hook types from plugins.